Once a week, a commercial bakery has Claude Opus 5.6 plan oven schedules across all its sites. Claude reasons for 40,000 tokens or more, the connection often drops first, and the developer has wrapped the call in a retry loop.

Batch processing is the recommended route for this job. Responses take longer when Claude thinks, and a Claude API request with more than about 32,000 tokens of thinking can hit timeouts and connection limits. Retrying sends the same long request into the same limits.

The practical split is by expected thinking size. The weekly plan, well above roughly 32,000 thinking tokens, goes through batch processing. Quick daily adjustments that think far less can remain ordinary requests. In both cases `max_tokens` covers thinking and text together, so it needs room for the reasoning and the finished schedule.